A finance manager drafting text for a board deck is about to type a dot character in front of every line so they look like bullets. The SKILL.md template produced by ppt-template-creator, in Anthropic's anthropics/financial-services repository, says not to: "Do NOT add manual bullet characters," because the slide master handles formatting. The template's python-pptx code supplies plain text and sets a paragraph level, with level 0 for a header and level 1 for a bullet:

```python
content = [
    ("Section Header", 0),
    ("First bullet point", 1),
    ("Second bullet point", 1),
]

tf.paragraphs[0].text = content[0][0]
tf.paragraphs[0].level = content[0][1]
for text, level in content[1:]:
    p = tf.add_paragraph()
    p.text = text
    p.level = level
```

Here `tf` is the placeholder's text frame.